Tomás maintains a shared repository for a game studio. He added a list of forbidden models to the project's `.claude/settings.json`, committed it, and saw Claude Code show a warning while his teammates kept selecting those models.

The key he used, `deniedModels`, was right, but the location was wrong. In Claude Code, `deniedModels` has Managed scope, so it takes effect only in the settings an organization deploys. Claude Code ignores it, with a warning, in user settings, project settings, local settings, and anything passed through the `--settings` flag. Tomás has to ask whoever deploys the studio's managed settings to add it there.

The value is an array of model aliases or model IDs, such as `["claude-opus-5-5"]`. It is unset by default, which means no model is blocked. The key also requires Claude Code v2.1.283 or later.